# Review checklist for a new owner: Claude's Mobile app restriction

Someone taking over administration of a Claude Team or Enterprise organization can use this list to understand the Mobile app restriction setting, which governs members' use of Claude Mobile apps with a work account.

- [ ] **Confirm who holds the control.** It belongs to Owners, Primary Owners, and users in custom roles with Owner access. The same people can change it in HIPAA-ready organizations.
- [ ] **Check the plan.** Team and Enterprise plans both have the setting. Restricting by role exists only on Enterprise plans.
- [ ] **Work out the starting value.** The default is No restriction. Organizations that enable HIPAA for the first time starting December 2, 2026 are the exception: they begin with Block all mobile apps, so users' phones may hide the organization and later remove its saved copy. Organizations that enabled HIPAA before that date start with No restriction, and a later application of the HIPAA configuration leaves the setting alone.
- [ ] **Keep the BAA question separate.** The features an organization's BAA covers stay the same whichever option is selected.
- [ ] **Know where changes are recorded (Enterprise plans).** Changes to the organization setting appear in audit logs as `org_public_mobile_apps_enabled`, `org_public_mobile_apps_disabled`, `org_managed_mobile_apps_enabled`, or `org_managed_mobile_apps_disabled`. The Compliance API records them as `claude_organization_settings_updated`.
- [ ] **Don't search for blocked users' attempts.** Individual blocked attempts aren't logged.

The current option is found at Organization settings > Capabilities > Claude mobile apps, and it applies to every user, owners included.